**Briefing: Representative Populations in the NIH/FDA Protocol Template**

*Subject.* This briefing covers what the NIH/FDA protocol template, included in the clinical-trial-protocol skill of Anthropic's anthropics/healthcare repository, expects of a protocol's study population. The template is a suggested format for Phase 2 and 3 trials.

*The problem it identifies.* Clinical trials still face challenges in achieving clinically relevant demographic inclusion. For that reason the template calls it important to focus on clinically relevant potential participants "at the earliest stages of protocol development."

*The planning expectation.* Population characteristics have to be considered during the trial planning phase. Two outcomes depend on this: the trial adequately meeting its objectives, and the evidence covering the total population that may use the study intervention. Elderly and pediatric populations, women, and minorities are the examples given.

*The firm requirement.* Under Section 5.1, Inclusion Criteria, women and members of minority groups must be included in accordance with the NIH Policy on Inclusion of Women and Minorities as Participants In Research Involving Human Subjects.

*Fit to the trial.* The chosen population should suit the trial's phase and the stage of development the intervention has reached.

*Placement in the document.* Section 5, Study Population, carries no text of its own directly under the heading. Writers describe the population and participant recruitment in the subsections below it.

*Several populations.* If a trial studies more than one population, the eligibility criteria are layered. Inclusion and exclusion criteria common to all groups come first, followed by those specific to each subpopulation.